Browser actions in the Claude Messages API that carry no `tab_id` are applied to whichever tab is active. Changing which tab holds that role takes a call that names the new tab through a `tab_id` string, which in this case is required. The tool for the job is `switch_tab`, and its calls appear as a `BrowserSwitchTabToolUseBlock`.

```
name: "switch_tab"
toolset_name: "browser"
input: BrowserSwitchTabInput
```